**Q: I've paired my masked AWS variables in Claude Code. Each of the three env var entries could have its own host list, so which one decides where requests get re-signed? And what happens to my session token?**

The access key ID's entry is the one that counts. For a credential grouped in `sandbox.credentials.awsPairs`, the sandbox proxy can re-sign requests on the hosts in the `injectHosts` list of the `sandbox.credentials.envVars` entry named by `accessKeyIdVar`. As with any `injectHosts` list, each host must also be allowed by `sandbox.network.allowedDomains`.

As for the token, when the pair sets the optional `sessionTokenVar`, the proxy sends the real session token as `x-amz-security-token` on the requests it re-signs. AWS STS and IAM are stricter: only `GetCallerIdentity` is re-signed unless the list holds the host's exact name.